**Q: How do I set up triggers and permissions for a weekly Claude Security scan in GitHub Actions?**

The plugin's sample is a second file, `.github/workflows/claude-security-scheduled.yml`:

```yaml
on:
  schedule:
    - cron: "23 4 * * 1"
  workflow_dispatch:

permissions:
  contents: read

jobs:
  claude-security-scheduled:
    runs-on: ubuntu-24.04
    timeout-minutes: 360
```

The example cron runs on Mondays at 04:23 UTC on the default branch, and you pick your own day and time. `workflow_dispatch` allows a manual run on a branch you choose. The only permission it grants is `contents: read`. Keep the job name `claude-security-scheduled` different from the pull request job's name, and keep `ubuntu-24.04`, because only GitHub-hosted Linux runners work. The job's time limit is 360 minutes.